**Q: New to Claude Code hooks. When a tool fails, what data does my script actually get?**

A `PostToolUseFailure` hook, which runs after a tool that started executing fails, receives JSON with the same `tool_name` and `tool_input` fields as a `PostToolUse` hook. Error details arrive as top-level fields: `error` is a string describing what went wrong, while `is_interrupt` and `duration_ms` are optional. When the failed tool is an MCP tool, the input also carries the `mcp_server` object. Command hooks read this on stdin, and HTTP hooks get it as the POST body.

Here is an excerpt from a failed `npm test` call:

```json
{
  "hook_event_name": "PostToolUseFailure",
  "tool_name": "Bash",
  "tool_input": {
    "command": "npm test",
    "description": "Run test suite"
  },
  "error": "Exit code 1\nError: Cannot find module 'express'",
  "is_interrupt": false,
  "duration_ms": 4187
}
```